List Federation Rules is a Claude API endpoint, called as `GET /v1/organizations/federation_rules`, that returns the federation rules in your organization. These rules belong to workload identity federation (WIF). The call needs an OAuth access token with the `org:admin` scope, and Admin API keys are not accepted. Results can be narrowed to one issuer with `issuer_id`, and archived rules appear only when `include_archived=true` is passed.